**Picking a Compliance API delete endpoint by target**

What a Claude Enterprise organization wants to remove from claude.ai determines which Compliance API endpoint to call. For one file, whether it sits in a chat or a project, use Delete file. For one plain-text project document with a known ID, use Delete project document. A whole project calls for Delete project. To remove a conversation along with its messages and the files attached to them, call Delete chat.